`/math-proof:solo` is the lighter of the two skills in Anthropic's math-proof plugin for Claude Code, and the plugin's README says to try it first. Under this skill Claude works the mathematics problem itself, in the user's own session, as one long turn. Its instructions are to write the plan and each intermediate result to a notes file before reasoning further, so that nothing already written is lost if a response is cut off at the output limit.